If someone texts several photos in one iMessage, a Claude Code assistant connected through Anthropic's iMessage plugin can look at each of them. `chat.db`, the macOS Messages database, records absolute filesystem paths for attachments, so the plugin hands the assistant one local path per image to `Read`, named `image_path`, `image_path_2`, and onward. When the assistant sends attachments itself, the text is sent first and the files follow as their own messages.